`--workdir` sets the directory that tools operate in when `ant beta:worker poll` serves a self-hosted Claude Managed Agents environment. It defaults to `.`, and tool calls are sandboxed to it. Other flags of this `ant` CLI command include `--environment-key`, which overrides the environment variable, plus `--unrestricted-paths`, `--max-idle` (default `60s`) and `--log-format`; `ant beta:worker poll --help` describes them. Flags fall back to `ANTHROPIC_ENVIRONMENT_ID` and `ANTHROPIC_ENVIRONMENT_KEY`.